Diego is a contractor building a table view that shows where each automation identity has access. He needs column names before writing any parsing code.

The example 200 response of the Claude API's List Workspaces For Service Account endpoint, `GET /v1/organizations/service_accounts/{service_account_id}/workspaces`, shows six fields on an entry in `data`: `created_by_actor_id`, `implicit`, `service_account_id`, `type`, `workspace_id` and `workspace_role`.

```json
{
  "data": [
    {
      "created_by_actor_id": "created_by_actor_id",
      "implicit": true,
      "service_account_id": "service_account_id",
      "type": "service_account_workspace_member",
      "workspace_id": "workspace_id",
      "workspace_role": "workspace_admin"
    }
  ],
  "next_page": "next_page"
}
```

In this example `type` has the value `"service_account_workspace_member"`. `workspace_role` is the service account's role in that workspace, and `implicit: true` marks the default-workspace membership returned when no explicit one exists. To fetch real data, Diego needs an OAuth access token with the `org:admin` scope, because the endpoint does not accept Admin API keys.